At the end of a long working session, a startup founder wants to know what all the delegated work cost him. He also wonders whether spreading it across different models was any cheaper than sending everything to one.

The `/bill` command of Abo Fles, a Claude marketplace plugin that picks a model and effort for each subagent, reports on both.

```
/bill
```

It shows what this session's subagents cost in two forms. The first is the unit index per model and per side, where a side is an agent's role, such as Analyse, Verify or Approve. The second is the real tokens and dollars. The command also shows what Abo Fles saved compared with running all of those subagents on one model, which is the comparison the founder was asking about.